**We run an older Haiku and a newer Opus, partly through Google Cloud. Is the tool that explains prompt cache misses limited to the latest models?**

It isn't. Cache diagnostics, which compares consecutive requests and reports where the prompt prefix diverged, is available on every model, including `claude-haiku-4-5-20251001` and `claude-opus-5-6`. You use it through the Messages API by adding the `diagnostics` object to `/v1/messages` requests. It works on the Claude API and on Claude Models on Google Cloud (Anthropic managed), with stable status on both.

Managed Agents is the exception: cache diagnostics is not available there. Keep in mind that the prompt cache is per-model, so comparing a request on one model against a response from another reports `model_changed`.